**Q: We pushed the `otlpContentCapture` policy to every laptop. That governs everything people do in Claude on those machines, correct?**

Not everything. `otlpContentCapture` is a managed configuration key, or device policy, that selects which content Cowork's OpenTelemetry monitoring events carry. Cowork sessions running on a device follow the key deployed there. Cowork sessions that run in the cloud but start from Claude Desktop on that device can follow it as well. A chat in the unified Claude experience is different: it ignores the key and follows the organization's **Content capture** checkboxes in **Organization settings > Data and privacy**. Those checkboxes aren't available to every organization yet. Monitoring requires a Team or Enterprise plan.